Someone working on a fitness coaching app has written Java code that tags each outgoing Claude call with the name of the screen that triggered it. She needs a sample request object to feed into that code and asks what the setup should look like on the current SDK.

That tagging code is an interceptor, and it works on the `HttpRequest` type in the Claude API Java SDK. In the SDK version that uses API version `2026-10-21`, she creates one with the builder and sets the base URL along with the method:

```java
HttpRequest request = HttpRequest.builder()
    .method(HttpMethod.GET)
    .baseUrl("https://api.anthropic.com")
    .build();
```

The `baseUrl` line is required. A v2 snippet that set only the method used to produce a request with a `null` base URL, and on this version the same snippet makes `build()` throw an `IllegalStateException`.